**Putting a human between a Claude Managed Agents agent and a risky decision**

A person can review an agent's recommendation on Claude Managed Agents through an ordinary custom tool. Any custom-tool call leaves the session idle with stop reason `requires_action` until the application replies, so the application can use that wait to ask a reviewer. In the Claude Cookbook's Python fraud-review example for MongoDB Atlas, the reviewer's approve or reject goes back under the key `human_decision`, while other calls run their data handlers. The tool whose calls are routed to the human resolver is named `escalate`.

```python
if call.name == "escalate":
    verdict = resolver(call.input)  # "approve" or "reject"
    send(event_id, {"human_decision": verdict})
```